Tomás, a freelance developer, already builds on Zoho's development platform. He would like to reach its services while he is writing code. In the Claude marketplace he finds the Catalyst by Zoho entry, but one phrase makes him pause, and he asks a colleague what the plugin is supposed to do.

The phrase is "The Codex plugin." That is the name the Catalyst by Zoho listing uses for the plugin in its description, although the entry is in the Claude marketplace and carries an "Add to Claude" link. The full claim reads: "The Codex plugin helps developers use Catalyst services directly from their coding workflow."

So the stated audience is developers like Tomás, and the stated purpose is access to the services of Catalyst, a full-stack development platform, from within the coding workflow itself.